A fitness-coaching app uses one SDK client for everything: long agent sessions that build training plans, and quick one-off model calls that write push-notification text. After the client is pointed at a self-hosted Claude Managed Agents server, the training plans still work, but every notification call fails as "not found."

The notification calls use the Messages API. On a self-hosted Claude Managed Agents server, requests to the Messages API and to other APIs outside Managed Agents return a `404` error. The fix is a second SDK client that calls the Claude API or the app's inference provider. The first client keeps handling agent sessions, and the second handles the notification text.

Dreams requests also return a `404` error on a self-hosted server, but the remedy differs: remove those calls from the client.